**`request-id` on an access token `401`**

`request-id` is the header that holds the request ID when the Claude API returns a `401` for an access token in linked billing (Claude Platform OAuth, beta). That is true on `/v1/messages` and on `/v1/chat/completions` alike. The body is also the same on both: it follows the `/v1/messages` error form. On `/v1/chat/completions` this departs from other linked billing refusals, which use `x-request-id` and put the error type in `error.code`.